**Which extra systems should I hook up to Anthropic's Customer Support plugin, and where?**

The configuration guidance for the Customer Support plugin, part of Anthropic's knowledge-work-plugins repository on GitHub, names four additional data sources. They are a support platform (your ticketing system), a knowledge base (your wiki), a project tracker (your issue tracker) and a CRM. All four are connected through your Claude settings. They are suggested for the richest experience, since the plugin already works out of the box with its included MCP connections.